In a single week, a solo practitioner takes on a new client, checks what else is open, returns to an older engagement, wraps one up and then wants to work without any client in mind. She wonders whether one tool covers all five moments.

The matter-workspace skill in the regulatory-legal plugin of Anthropic's claude-for-legal repository has a subcommand for each, typed after `/regulatory-legal:matter-workspace`. A slug is the matter's short name.

- `new <slug>` creates a matter workspace, runs a short intake and writes `matter.md`.
- `list` prints a table of matters with their status and the active flag.
- `switch <slug>` sets the active matter.
- `close <slug>` archives a matter.
- `none` detaches from any active matter, so work happens at practice level only.

For her last need, she runs `/regulatory-legal:matter-workspace none`.